**Q: Our product team wants an optional "custom instructions" box for power users of our Claude-based tool. It's off by default, so we assume we stay non-promptable. Fair?**

That assumption is mistaken. The instruction guardrail for a non-promptable Claude offering is that you write every instruction, and making the box optional doesn't exempt it.

Three controls stay out of end customers' hands, even as opt-in settings:

- editing the system prompt
- picking which tools Claude uses
- adding "custom instructions"

A non-promptable offering depends on limits your product enforces on what customers send, what they see, or both. A settings toggle that lets a customer supply directions to Claude works against the limit on instructions.